`/diff` is the Claude Code command for reviewing the changes in your working tree. What it shows includes the edits Claude has made so far, along with the other changes present in that working tree. In a typical workflow you run it before you ship, to see what changed.

```
/diff
```